"Export CSV" and "Manage SCIM" are the two controls for verifying SCIM sync status in a Claude Enterprise organization. "Export CSV", at Organization settings > Members, downloads the current view of the organization's membership. "Manage SCIM", at Organization settings > Organization and access, shows what WorkOS, the integration connected to the identity provider, currently holds for the organization.